# A conversation about auditing Claude Tag changes

Two engineers at a Claude Enterprise organization discuss a tool built on the beta Claude Tag API, which only such organizations can use.

**Mira:** My tool reapplies our configuration every hour. Can I treat a newer `updated_at` on a Bundle credential as proof that something changed?

**Tomas:** Only if the tool leaves the secret out. A request that alters nothing writes nothing, with one exception: sending a credential's secret always moves `updated_at`. Java and PHP call the field `updatedAt`, and C# and Go call it `UpdatedAt`.

**Mira:** One stored credential ID started returning `404`, and nobody deleted it.

**Tomas:** Ask whether a person replaced its secret in claude.ai. The ID returns `404` after that.

**Mira:** An admin also says I wiped her edit to a Bundle's instructions.

**Tomas:** That's possible. No request takes a precondition, so the last write wins. If she saved between your read and your write, yours replaced hers. Settings behave the same way. Had her change landed while your request was running, you might have received a `409` conflict error.

**Mira:** Would giving my tool its own key at least isolate its traffic?

**Tomas:** No. Every key in the organization shares one read budget and one change budget. Those two rate-limit budgets are separate only from the other Admin API limits.

**Mira:** Last one. My report crashes if a setting's source has a `type` I haven't mapped.

**Tomas:** Print it as a plain string. That `type` can gain values at any time, and so can the `type` of a guest policy, a reply mode, a Bundle target, a credential's authentication or a domain entry's action.